"It forgets where it is," reads the bug report for a genealogy site's import helper. Claude sets an environment variable in one turn, and the next command acts as though it never existed. The developer's handler launches a fresh shell for every request, on the assumption that the API remembers the rest.

The helper uses the bash tool, through which Claude requests shell commands that the application runs. Its session state is client-side. Maintaining the shell session between turns is the application's responsibility.

The fix is to keep one bash process alive across tool calls and send every command to it. The working directory, environment variables and created files then persist, as this Python list of commands shows:

```python
commands = [
    "cd /tmp",
    "echo 'Hello' > test.txt",
    "cat test.txt",  # The session is still in /tmp
]
```